**Q: Does the Avanquest extension for Claude Desktop do OCR or extraction, or does it stop at editing files?**

It includes both. The Avanquest PDF API Extension lists four analysis and extraction tools: `pdf_analyze_tag`, `pdf_insight`, `pdf_document_extract` and `pdf_ocr`. OCR stands for optical character recognition, which means reading text from images of pages. The plugin's Claude marketplace listing names "advanced analysis of tags, forms, signatures, and attachments" among its features, next to conversion, merging, splitting, compression and page editing. The extension is an MCP (Model Context Protocol) server, and Claude Desktop uses it to reach these tools through the Avanquest PDF API.